**Worked example: sorting a wish list by release in the Anthropic TypeScript Vertex SDK**

A team runs version 0.16.0 (2026-04-10) of Anthropic's TypeScript package for Google Vertex, found at `packages/vertex-sdk` in the SDK repository. It has four requests and wants to know which of them can be met without crossing a release marked as breaking.

**Step 1: match each request to its release.**

| Request | Version | Date |
|---|---|---|
| Client middleware | 0.17.0 | 2026-06-05 |
| Lazy parsing of partial tool JSON input in streams | 0.18.0 | 2026-06-18 |
| `execution_identity` on Managed Agents agents | 0.21.0 | 2026-10-14 |
| Importing `package.json` from each package | 1.2.0 | 2026-12-09 |

**Step 2: locate the breaking release.** After 0.16.0, the release that carried a breaking-change label was 1.0.0 (2026-10-21), which added support for API version 2026-10-21.

**Step 3: split the list.** Middleware, lazy parsing and `execution_identity` were all added before 1.0.0, so version 0.21.0 satisfies those three. The `package.json` import was added in 1.2.0, on the far side of the breaking change.

**Step 4: check what else 0.21.0 brought.** That release also added native OpenTelemetry tracing. If the team's app registers a global tracer provider, the SDK will create spans with it and they will be exported with the app's other traces. Requests will also get trace context headers from the global propagator. Passing `openTelemetry: false` to the client or setting `ANTHROPIC_OPEN_TELEMETRY=false` turns tracing off.

**Result.** The team upgrades to 0.21.0 first, then schedules the move to 1.2.0 as separate work that includes testing against API version 2026-10-21.